A retired teacher has heard about an immersive experience that her grandson might enjoy. Before she suggests it to his parents, she wants four answers: when it runs, where it takes place, how it is rated, and what it costs.

Those questions match what Fever Event Discovery offers. The plugin appears in the Claude marketplace and explores live entertainment worldwide through Fever. According to its listing, it provides event details including schedules, venues, ratings, and pricing. The schedule answers when, the venue answers where, the rating shows how the event is scored, and the pricing gives the cost.

She adds the plugin with the "Add to Claude" link on its listing. The listing says events can be searched by keyword, among other options, and it names immersive experiences as one of the categories covered, so she has a way to look for the event and then its details.